**A user's name as a tool input**

A name passed as a tool input is an unreliable way to identify a user on an MCP server protected by an API key. A company's developers could have Claude send each staff member's name when calling a room booking tool, but anyone on staff could then ask Claude to book a room in a coworker's name. OAuth avoids this problem: the access token, a temporary secret that Claude gets after the person signs in, tells the MCP server who the staff member is.